A support team keeps its ticket tools on a server that speaks MCP, and a Java developer wants Claude to use them while drafting replies. He has added the server to the request builder and wonders whether that one line is the whole setup.

It is half. The MCP connector, the Claude API feature that links a request to an MCP server, takes two builder calls together in the Java SDK: one adds the server, and the other adds a toolset that refers to the server by name.

```java
.addMcpServer(...)
.addTool(BetaMcpToolset.builder().mcpServerName(...).build())
```

The connector is beta. The support tool therefore calls `client.beta().messages()` and imports `BetaMcpToolset` and `MessageCreateParams` from `com.anthropic.models.beta.messages`. That package also holds `BetaRequestMcpServerUrlDefinition`.